SEP-1319, created on 2025-08-08, is a Model Context Protocol (MCP) proposal that turns RPC request payloads into standalone, named schemas. Its primary impact lands on developers who read the MCP specification, along with tools that parse it. Those readers find the data model, such as `CallToolRequestParams`, defined apart from the JSON-RPC wrapper that transports it, such as `CallToolRequest`. Existing compliant clients and servers are not where the impact falls, since SEP-1319 requires no changes from them and the JSON messages they exchange stay the same.